A small gap can appear between the number of tokens counted before a Claude API request and the number of input tokens actually used when the message is created. Such a difference is consistent with how the feature is defined: token counting, available through the `messages/count_tokens` method, returns an estimate of the input tokens, and the real figure might vary from it slightly.